Noor manages the Macs at an architecture practice. One machine had an update waiting for a day without restarting the app, and its keychain had been locked the whole time.

This matches a change in Claude Desktop v5.11492.0 (2026-11-12) for third-party (3P) deployments, which use the organization's own model provider. It concerned `autoUpdaterEnforcementHours` and `installedUpdateEnforcementHours`, the settings that time update restarts. With no number set, the restart on macOS now waits while the keychain is locked, for up to 72 hours. The reason is that a saved provider API key should still open afterwards.

Noor can leave the settings without a number and accept that wait, which ends within 72 hours. With a number set, a locked keychain doesn't delay the restart.